**Do I need a finished PDF to use RIA Sign from Claude? I assumed it only sends files.**

It does more than send files. The RIA Sign plugin can draft a contract from a plain-language description, so you can explain the agreement in ordinary words and get a draft. If you already have the wording, it can send that contract text instead. For agreements you reuse, the plugin saves contract templates with placeholders, and each signer fills in those placeholders when signing. Sending a ready-made PDF to one or more signers is also supported, as one option among these.